Finding out which organization-managed key blocked a shell grant in a Claude Code plugin eval means looking past the per-run progress line, which truncates the message before the key. If you ran `claude plugin eval` (v2.1.269 or later) with `--json`, open the JSON result and check the run's `error` field. Otherwise the summary table shows it under `NOTES`, for example `sandbox.enabled is false`. When a managed key is responsible, the message closes with `this machine's managed settings:` plus that key.